A leatherworker opens his workshop on Monday with a backlog of Etsy orders and time to finish only some of them. His question is simple: what has to go out today, and is anything already late?

In the Order Management for Etsy plugin, listed in the Claude marketplace, the skill named `orders-to-ship` answers it. It shows the open Etsy orders that still need to be shipped and puts the most urgent first. The list includes ship-by dates and personalization, which is the custom text a buyer requested, such as initials for a wallet. The skill is meant for when a seller asks what to ship today or which orders are late, open or pending. The leatherworker can ask in chat and then work down the list from the top.